**What exactly gets saved when I use cache diagnostics, and does it happen on all my Claude API traffic?**

Only requests that include the `diagnostics` object get a stored record, called a fingerprint. The object is the opt-in, and requests without it leave no fingerprint. Cache diagnostics uses the fingerprint to compare a later Messages API request with the earlier one and report where the prompt diverged.

A fingerprint contains only cryptographic hashes and token-count estimates, never raw prompt content. It is keyed by the response `id`, scoped to your organization and workspace, expires after a short period, and serves no other purpose. Include the object on every turn you want to compare against later, using `"previous_message_id": null` on the first.